During an outage, an on-call engineer often hears about the problem late, while support staff answer dozens of near-identical complaints one by one. Anthropic's Zendesk case study gives incident triage as an example of what a Zendesk custom agent, running on Claude, does in this situation. When a lot of similar tickets come in at once, the agent notices. It files a Jira issue, posts in Slack to let engineers know, and tells the affected customers that the problem is being worked on. Once the fix ships, the agent closes all the related tickets and adds a note explaining what went wrong. The engineers still make the fix, while the agent handles the reporting, updates and cleanup.